A `max_tokens` stop in the Claude Messages API can leave an incomplete `tool_use` block, meaning a tool call that was only partly generated. Getting the full call takes a retry with a higher `max_tokens`. For requests without strict tools, this Python SDK pattern inspects the last content block, then resends the original `messages` and `tools`:

```python
if response.stop_reason == "max_tokens":
    last_block = response.content[-1]
    if last_block.type == "tool_use":
        response = client.messages.create(
            model="claude-opus-5-6",
            max_tokens=4096,
            messages=messages,
            tools=tools,
        )
```

With Resumable Messages (beta) enabled, use that feature's handling instead.